The `cma-server-keys` Secret in the `cma-server` namespace holds the server API key of a self-hosted Claude Managed Agents install on Kubernetes, in the field `CMA_SERVER__API_KEY`. The `ant` CLI uses that key to talk to a port-forwarded server. Export it along with the forwarded address:

```bash
export ANTHROPIC_BASE_URL=http://127.0.0.1:8400
export ANTHROPIC_API_KEY=$(kubectl -n cma-server get secret cma-server-keys -o jsonpath='{.data.CMA_SERVER__API_KEY}' | base64 -d)
```

These names apply to a new install. If the server values file has `earlierNames: true`, the names differ.